One Managed Agents (beta) session can have its model requests pinned to a geography without any edit to the saved agent. The session is created with a `model` override that carries `"us"` or `"global"` in the `inference_geo` field, the same field an agent's own `model` config object accepts. Since such an override does not inherit the agent's `effort`, the example sets that too.

```typescript
agent: {
  type: "agent_with_overrides",
  id: "agent_abc123",
  model: { id: "claude-opus-5-6", inference_geo: "global", effort: "high" },
}
```